Enable API Key is an endpoint of the Claude API, called as `POST /v1/organizations/api_keys/{api_key_id}/enable`. It turns a disabled API key back on, and the key's `status` becomes `active`. The endpoint has two limits. An API key that has been archived or has expired can't be turned back on. A disabled Admin API key is also outside its reach, because that kind of key can be turned back on only in the Console.